`Edits` is the slice on `anthropic.BetaContextManagementConfigParam` where a Go program lists the context-management edits for a beta Claude API request. The Anthropic Go SDK's edit types include `BetaCompact20260112EditParam` for compaction, `BetaClearToolUses20250919EditParam` for clearing old tool results, and `BetaClearThinking20251015EditParam`. Elements of the slice have the union type `anthropic.BetaContextManagementConfigEditUnionParam`. Compaction runs under the `compact-2026-01-12` beta, while the two clearing types need `context-management-2025-06-27`.

```go
cfg := anthropic.BetaContextManagementConfigParam{
    Edits: []anthropic.BetaContextManagementConfigEditUnionParam{
        {OfCompact20260112: &anthropic.BetaCompact20260112EditParam{}},
    },
}
```